A day-by-day record of an account's spend in Claude for Government is available as the Credit burndown CSV file, which covers the last 30 days unless the 90 days window is selected, in which case it covers 90. A record of credits added to the account is the Credit top-ups file. Both appear in the Analytics page's Download menu, provided the viewer can see the credit panel in the Self-managed tiers view.